**`CLAUDE_CODE_PROCESS_WRAPPER` with an unusable value**

`CLAUDE_CODE_PROCESS_WRAPPER` is the Claude Code environment variable that names a launcher, an executable that Claude Code processes are started through. If the variable is set but its value can't be used, Claude Code refuses to start the affected process instead of running it without the launcher. The configuration error begins with the variable name and then gives the reason:

```text
CLAUDE_CODE_PROCESS_WRAPPER: launcher `/opt/corp/launcher` is not an executable regular file
```